`claude_code_approvals_org_settings_updated` is an activity in the Claude Compliance API feed (`GET /v1/compliance/activities`) recording that Claude Approvals was set to on or off for the whole Claude organization. The `actor` shows how it happened. A person as actor set it in the organization's settings. A `system_actor` means a policy file in one of the organization's repositories turned it on. An `anthropic_actor` means Anthropic staff turned it off. The `system_actor` and `anthropic_actor` cases happen only where the organization had no saved value.